A newsroom's fact-summary agents run on a self-hosted Claude Managed Agents server on Compute Engine. The developer has set `inference.provider` to `vertex`, which sends model calls to Claude Models on Google Cloud (Google managed), and he is unsure which identity the server will call as and what it must be granted.

The server uses Google Application Default Credentials. These come from the file that `GOOGLE_APPLICATION_CREDENTIALS` names, or from the service account that Compute Engine, Cloud Run, or GKE attaches. On his virtual machine, the attached service account can serve as the identity.

Three things must then be in place:

* The identity holds the `roles/aiplatform.user` role on the project.
* The project has the `aiplatform.googleapis.com` API enabled.
* The project has the Claude models that the agents use enabled.

The project in question is the one set as `project_id` under `inference:`, where calls are made and billed.